Key-value data, such as words paired with their translations, can break schema generation for Claude structured outputs in Java. A class like the following fails validation in the Claude Java SDK:

```java
static class Glossary {
    public Map<String, String> translations;
}
```

The rule at work is that every class has to define one or more properties for the JSON schema. In the derived schema, the `"properties"` field generated for `translations` has nothing in it, and the cause is the field's `Map` type.